**Signing in on a remote Linux box with no browser**

Bogdan, a research engineer, does his work on a lab server that he reaches over SSH. It has no display, yet a tool he added to Claude Code there wants a browser login.

The `claude mcp login` command, which runs the OAuth flow for a configured MCP (Model Context Protocol) server from the shell, handles this. It detects when no local browser is available, such as in an SSH session or on Linux without a display server, and prints the authorization URL instead of trying to open a browser.

The paste step needs an interactive terminal, so Bogdan connects with `ssh -t` and then runs:

```bash
claude mcp login sentry
```

He opens the printed URL on his laptop, logs in, copies the full redirect URL from the browser's address bar, and pastes it back at the prompt.